**`400 invalid_request_error` for a mismatched user profile**

`400 invalid_request_error` is what comes back when a request authenticates with one Linked billing customer's OAuth access token yet names another of your user profiles. A user profile is the record of yours that a customer's Claude organization is tied to through a connection. Getting this error on purpose is a way to confirm that the token is confined to its own customer. Linked billing is part of Claude Platform OAuth, a Beta Service.